srt-proxy, the standalone HTTP proxy in Anthropic's Sandbox Runtime, restricts its client in three related ways. It allows no opaque tunnels: every CONNECT is TLS-terminated, so the decider, the process that rules on requests, sees every request. It pins names: the Host header and the TLS server name must name the CONNECT target. And it refuses spellings rather than normalizing them, so non-ASCII hosts and unusual request targets are refused before the decider is asked.